A museum's audio-guide backend is littered with print statements, added so the developer could see what the Python service sends to Claude and what comes back while the beta tool runner loops through exhibit lookups.

The Python SDK for the Claude API has a switch for that. Setting the `ANTHROPIC_LOG` environment variable turns on the SDK's logging, which includes request and response detail:

```bash
export ANTHROPIC_LOG=info

# More verbose output
export ANTHROPIC_LOG=debug
```

Use `info` for the ordinary level and `debug` for more verbose output. Three SDKs read the variable: Python, TypeScript and Java. The other four with a tool runner, which are Go, Ruby, C# and PHP, don't read it. If the museum's gift-shop bot is written in PHP, exporting the same variable on that server will not turn on any SDK logging.